Halfway through a certificate migration, a game studio's build engineer notices something odd. The new deployment, which he thought of as a standby, is already handling some of Claude's calls to the studio's bug-tracker server, while other calls still go through the old one.

This is expected for an MCP tunnel in Claude Enterprise. Changing the certificate option means running a second install with the new option beside the first, and while both are connected, either install can receive any request. He should treat the second install as live from the moment it connects.

The overlap also affects capacity: both installs count toward the tunnel limits. All installs together must total at most three tunnel clients, meaning Helm pods and hosts, or one can be refused. He removes the first install once the second passes the setup page's tool call test.